An unfamiliar session with a noticeable cost raises the question of who launched it. For Claude Managed Agents (beta), the Claude Console has the answer without any code: go to `platform.claude.com/sessions`, the Sessions page, and locate the session in the workspace's list. Whoever started it is shown in the column titled **Created by**.